Vision capabilities, PDF processing, citation generation and prompt caching are four of Claude's advanced features. A developer who wants to learn to use them while working with Anthropic models through Google Cloud's Agent Platform has a matching option in Claude Academy. They are covered in the course that carries the title "Claude on Google Cloud".